Baggage, in OpenTelemetry, is a set of key-value pairs that a request carries in its W3C `baggage` header. The Anthropic SDK sends your baggage to the Claude API with each request if the propagator that your application registered writes baggage. That propagator, the component that writes tracing headers, also sends trace context such as `traceparent`. Registering only the W3C trace context propagator leaves baggage out of the requests, and the API still receives the trace context.